`PLAN.md`, the plan file used by Anthropic's single-agent-loop-kit skill, is where step 4 says to record the problems that calling a subagent as a tool does not fix. These are the subagent's own prompt, owner and evals, the detail lost in summaries, the latency of a nested model loop, and the usually larger structured result. They are written down so that they are revisited, and the step gives the next model upgrade as an example of when.